**Advisor tool definition: which fields are fixed strings, and which do I choose?**

Of the three required string fields, two are fixed. `type` has to be `"advisor_20260301"` and `name` has to be `"advisor"`. You choose `model`, the ID of the advisor model that your executor (the request's main model) consults.

```json
{"type": "advisor_20260301", "name": "advisor", "model": "claude-opus-5-6"}
```

That entry in the Messages API `tools` array is a complete definition. Two things follow from `model`: it must make a valid pair with the executor, and advisor calls are billed at that model's rates. For example, `claude-sonnet-5` as executor pairs with `claude-opus-5-6` as advisor. The tool is in beta, so send the `advisor-tool-2026-03-01` beta header.